Checking a pipeline's status, reading its job logs, opening or reviewing a merge request, browsing and managing Git repositories, handling issues and milestones, and working on a project wiki are all GitLab tasks that can be done from Claude Code. These are the key capabilities named on the Claude plugin marketplace page for the GitLab plugin.